Anthropic's November 19, 2025 article on creating Skills describes how Claude decides which skills to invoke, without naming a particular model version. Skills are custom instructions that extend Claude's capabilities, and each has a description saying when to activate it. According to the article, Claude evaluates the request against these descriptions using semantic understanding. It determines contextual relevance and does not rely on keyword matching. Multiple skills can activate if they address different aspects of the request.